**I'm a bookkeeper, and summaries only get me so far. Does the Xero plugin for Claude reach the underlying stuff like accounts, bank transactions or contacts?**

It does. The Xero plugin in the Claude marketplace includes five tools for accounting and reference data. The chart of accounts is covered by `get_chart_of_accounts`, and bank account transactions by `get_bank_account_transactions`. For tracking categories there is `get_tracking_categories`, and for contacts there is `get_contacts`. The fifth is `get_1099_report_summary`, named for a summary of the 1099 report. All five carry the `get_` prefix, and Claude uses the plugin with read-only access to Xero, so they retrieve this information without altering your records.